The GitHub MCP server's address is `https://api.githubcopilot.com/mcp/`, and a Claude Managed Agents (beta) agent declares it as a `url`-type entry in `mcp_servers`. A matching `mcp_toolset` in `tools` refers to the server by the name `github`. Only the URL is stored on the agent; the definition holds no authentication token. In the Python SDK:

```python
agent = client.beta.agents.create(
    name="Code Reviewer",
    model="claude-opus-5-6",
    system="You are a code review assistant with access to GitHub.",
    mcp_servers=[
        {"type": "url", "name": "github", "url": "https://api.githubcopilot.com/mcp/"},
    ],
    tools=[
        {"type": "mcp_toolset", "mcp_server_name": "github"},
    ],
)
```